**A contractor set up one of our Google Cloud projects with their own Anthropic organization a while ago. Now I need it tied to ours so we can send user profile IDs to Claude Models on Google Cloud (Google managed). Can a project belong to both?**

Not through the Verification Portal, the tool you use to link cloud accounts and projects to the Anthropic organization that creates your user profiles. It refuses any account or project that's already linked to another organization, so your attempt will be turned away while the contractor's link exists. The same refusal applies to AWS accounts used with Amazon Bedrock. You can't remove the existing link yourself either. Contact your Anthropic account team and ask them to move the project to your organization.